**I wrote "I authorize this" right in my message and the call was still denied. Is my wording not strong enough?**

Rewording may not help. Under the `auto` permission policy in Claude Managed Agents (beta), what you post in `user.message` events counts as your intent, and it can lead the server to allow a call it would otherwise deny. That influence has a limit: the server evaluates some calls as high-risk regardless of who asks.

To confirm what happened, inspect the tool-use event. A `reason_code` of `high_risk` inside `evaluation` marks a high-risk denial, which your client can't override. A `deny` with `indeterminate` has a different cause, such as exhausted credits or a spend limit.